Hovering over `max_tokens` in a request, `usage` in a response or the method `client.messages.create()` brings up an explanation in most modern editors. The text comes from docstrings that ship with the Anthropic TypeScript SDK, covering every method, request parameter and response field. Alongside that inline documentation, the Claude API library supplies TypeScript definitions, with no request parameter or response field left untyped.